A freelance translator in Turin works through long documents with Claude most afternoons, and she keeps wondering how much of her allowance is left before she has to stop. She would like that information in front of her, written in ordinary language she can read at a glance. The Claude marketplace has a plugin for this called Ampolletta, made by GLP Labs. Its listing describes it as "Claude's usage limits always in view, in plain words," and gives the same tagline in Italian: "I limiti di Claude sempre in vista, in parole semplici." To find it, she browses the marketplace category Claude settings, where Ampolletta is filed, opens its page, and uses the Add to Claude button, which opens in a new tab.